While reviewing a teammate's shell script that retires unused credentials, Adaeze notices a line carrying a date, `2026-10-21`. She asks whether it is a leftover that can be deleted or something the call depends on.

The line is the `anthropic-version` header of the Claude API's Revoke API Key endpoint, which permanently and irreversibly turns an API key off. For this endpoint the header is an optional string. Anthropic's example request does include it:

```bash
curl https://api.anthropic.com/v1/organizations/api_keys/$API_KEY_ID/revoke \
    -X POST \
    -H 'Content-Length: 0' \
    -H 'anthropic-version: 2026-10-21' \
    -H "Authorization: Bearer $ANTHROPIC_API_KEY"
```

So the date is not a stray value: it is what the example sends for `anthropic-version`. The endpoint doesn't require the header, and Adaeze's team chooses to keep it so that their script matches the example.